**Troubleshooting: thin answers from Claude Opus 4.7 after moving from Claude Opus 4.6**

**Symptom.** An application on the Claude API switched from Claude Opus 4.6 to Claude Opus 4.7 and kept a `low` or `medium` value in `output_config.effort`, the Messages API setting that controls token spending. Responses now cover only the literal request, and reasoning on complex problems looks shallow.

**Likely cause.** Claude Opus 4.7 follows the effort level more strictly than Claude Opus 4.6, above all at `low` and `medium`. At lower levels it confines itself to what was asked.

**First fix: raise the level.** Shallow reasoning on hard problems calls for more effort, not for prompt workarounds. The `high` level often gives the best balance of quality and token efficiency on Claude Opus 4.7.

**If latency forces a low level.** Add targeted guidance to the prompt, as in this Python request:

```python
import anthropic

client = anthropic.Anthropic()

response = client.messages.create(
    model="claude-opus-4-7",
    max_tokens=4096,
    messages=[
        {
            "role": "user",
            "content": "Plan the migration order for these three services: "
            "auth, billing, search. This task involves multistep reasoning. "
            "Think carefully before responding.",
        }
    ],
    output_config={"effort": "low"},
)
```

Short, scoped tasks are where `low` fits best on Claude Opus 4.7. For a task with multiple sections, write out an explicit checklist of them.

**If you raise effort to `xhigh` or `max`.** Increase `max_tokens` as well, so that Claude Opus 4.7 has room to think and act across subagents and tool calls. A value of 64k tokens is a reasonable place to begin tuning.